**The `ce-project-tags-2026-10-09` beta header**

`ce-project-tags-2026-10-09` is the beta header value for project tags in the Claude Admin API. Project tags are in beta, so the value belongs on every project tags request, whether the call lists tag keys or sets tags on a project. Leaving the header off makes the endpoints unavailable to the request, and the Admin API answers with a `404` error.